**`platformOverrides`**

`platformOverrides` is an object in a `managedMcpServers` entry of Claude Desktop on 3P, with the children `win32` (Windows), `darwin` (macOS) and `linux`. On the matching operating system, each setting given there replaces the entry's own, and a setting left out keeps the entry's value. Lists and maps are replaced, not merged. A mistake under any operating system drops the server on all of them. The paths below are examples.

```json
"headersHelper": "/usr/local/bin/search-headers",
"platformOverrides": {
  "win32": { "headersHelper": "C:\\Tools\\search-headers.cmd" }
}
```